**How to run a catalog audit with the catalog-listings skill**

The catalog-listings skill belongs to the merchant agent in Anthropic's `anthropics/commerce-agents` repository. These are the steps it sets for Claude when an operator, the staff member who approves changes, wants content quality checked across many listings.

1. **Find candidates.** Call `search_listings` with an empty query and the quality filter.
2. **Read each candidate.** Call `get_listing` on the listings that the search returned.
3. **Apply one yardstick.** Every listing is measured on the same four things: missing attributes, descriptions too thin to search on, a category that the record contradicts, and no image where the type usually has one.
4. **Order and group the findings.** Rank them by impact, attach a fix to each, and group them by kind of fix. The aim is for the operator to approve a pattern instead of working through complaints one at a time.
5. **Handle wrong categories as ordinary updates.** A categorization fix is a listing update like any other and is staged in the same turn. Its destination is a category that a catalog read returned. Failing that, the destination is the name the request implies, written into the note as the assumption. The preview shows the category before and after, and the operator corrects the name there.
6. **Demonstrate before scaling.** For a bulk fix, show the pattern on one or two listings first. Stage the rest only once the operator confirms it.
7. **Batch the remainder.** Keep each batch within the per-change item cap, which limits how many items one change can hold, and say how many batches there are.
8. **Stay within the request.** A bulk change contains the edits the operator asked for. Anything else noticed on the way through is offered as a separate proposal.